**How long after I set `human_review` to `disabled` can Anthropic's reviewers still look at the workspace's data? I assumed it stops the moment the request succeeds.**

It doesn't stop at that moment. When a workspace's change to customer-owned storage under Enterprise Frontier Safeguards (EFS, in beta) also turns off Anthropic Human Review, turning it off can take up to 2 hours. Until then, Anthropic's review team might still review the workspace's data.

The delay applies whether you set `inference_data_privacy.human_review` to type `disabled` in the Admin API or save the bucket selection in the Claude Console. It is expected even when setup succeeded. Don't confuse it with the storage change for a workspace's first bucket, which usually takes effect within 10 minutes but can take longer.